An `anthropic_beta_external_storage` resource cannot be removed by the Anthropic Terraform provider while the storage is in use, because the Anthropic API refuses to delete such storage. A Terraform destroy then fails with the API's message, and so does any change that replaces the storage. After the failure, Terraform keeps the storage in its state.